**When a pilot outgrows the Test users list**

A product team wants 25 people to try its new Sign in with Claude button. Sign in with Claude is a beta feature, and a newly created OAuth app begins in testing, where access is limited to the people on its **Test users** list in the Claude Console. That list stops at 10. The other fifteen would be shown a message that the app is in testing, and the app would get `access_denied` for each one who came back to it.

**Option 1: rotate testers.** Run the pilot in waves and swap addresses between them. Each entry has to be the exact address of a Claude account, with letter case as the only tolerated difference; a plus-tagged form like `name+test@example.com` is treated as separate from `name@example.com`. Waves can overlap, because after an address is removed, the tokens that the app holds for that person might remain valid until expiry.

**Option 2: restrict the app to the organization.** If all 25 are members of the team's Claude Console organization, selecting that organization under **Who can link** makes the app active without any review. Outsiders can't sign in, and opening the app more widely later can lock members out until Anthropic approves it.

**Option 3: publish.** Normally this means a review, during which test users can still sign in. The exception is an organization that Anthropic invoices, whose app is live the moment it's published.

External pilot users rule out the second option, which leaves rotating the list or publishing.